A research assistant at a think tank has downloaded a report's web page and built her prompt. What she lacks is the line of Python that hands everything to Claude and brings back an answer.

That line is `client.messages.create` in the Anthropic Python library, which sends messages to the Claude API. The Claude Cookbook recipe for summarizing web pages with Claude Haiku calls it with three arguments:

```python
from anthropic import Anthropic

client = Anthropic()
MODEL_NAME = "claude-haiku-5-5"
messages = [{"role": "user", "content": prompt}]

response = client.messages.create(model=MODEL_NAME, max_tokens=2048, messages=messages)
```

`model` names the model, here `claude-haiku-5-5`. The recipe sets `max_tokens` to 2048 for the summary. `messages` holds the single user message, whose `prompt` contains the page content and the instruction to summarize. She reads the summary from the text blocks in `response.content`, selected by type, because the response may start with a thinking block.